Independent validation remains necessary for any purported investment in Anthropic, since the company recognizes neither transfers its board has not approved nor interests held through special purpose vehicles (SPVs). An investor might notice that a firm once flagged by Anthropic is no longer named and take that as a sign of approval. It is not one: removal carries no recognition or approval of related investment vehicles. Such changes come from periodic updates to Anthropic's published list of firms not authorized to buy or sell its shares.